**Numerical accuracy checks in the earnings-analysis skill**

The earnings-analysis skill belongs to the earnings-reviewer plugin in Anthropic's anthropics/financial-services GitHub repository. Its best-practices reference includes an accuracy checklist with five numerical checks to verify before an earnings update report is delivered. The figures must match the company's reported results exactly, and the math in every calculation must check out. Estimate changes have to be calculated correctly, the valuation math has to be accurate, and the charts must match the descriptions given in the text.